A build engineer triggers a changelog-writing agent from a pipeline using plain HTTP calls, with no client library installed. A teammate's version of the same job uses the SDK and has no special header code, so the engineer wonders what his own requests must carry.

Claude Managed Agents is in beta, and each request to one of its endpoints needs a beta header. The SDK and the `ant` CLI add it automatically, which explains the teammate's shorter code. Raw HTTP requests have to send it themselves:

```
anthropic-beta: managed-agents-2026-04-01
```

The engineer adds this line to every Managed Agents call that the pipeline makes. One exception applies: when the documentation page for the particular feature being called gives other header instructions, those instructions take precedence over this default.